A student finishing a coding bootcamp gets his project back with blunt comments. The blocks are indented five levels deep, some lines repeat work already done, the variable names say nothing, and one line packs several conditional expressions inside each other.

Each complaint matches something that Code Simplifier does. The plugin, listed in the Claude plugin marketplace, is an autonomous agent that refines code for clarity, consistency and maintainability. Its listing names four kinds of change. The agent reduces nesting depth, which is how many blocks sit inside one another. It eliminates redundant code. It improves variable and function naming. It also replaces nested ternaries, meaning one-line conditional expressions placed inside other ones, with clearer conditional structures such as switch statements.

The listing says these improvements preserve all original functionality and behavior, so the project should run as it did before.